A graduate student uses Claude Code to tidy the scripts behind his thesis charts. He likes to scribble half-formed ideas while he works, but he doesn't want those scraps to become part of what Claude reads. He also wants to know where such scribbles would end up.

The Session Notes plugin, listed on the Claude marketplace, answers both points. It offers a private notepad for each Claude Code session through the `/notes` command. According to its listing, the notepad is "saved as a plain file on your computer and never sent to Claude."

For the student, this means two things. His notes are stored on his own machine, in a plain file. And the contents are not passed to Claude, so anything he does want Claude to act on has to be told to Claude some other way than through the notepad.